**My habit after any repair is to revoke every old credential on both sides. Can I revoke our CA on the correct Claude Enterprise MCP tunnel as well, now that its ID is fixed?**

Don't. In the cleanup that follows a wrong tunnel domain or ID, a certificate authority (CA) is revoked only on the wrong tunnel. Revocation has no delay: every install that still uses the CA starts failing requests immediately, and the failures continue until an Owner adds that CA again or you replace it. On the correct tunnel, that could cut off the install you just repaired. Even on the wrong tunnel, leave the CA in place if one of its installs still uses it.